For data that ends today, the claude-tag-data-viz graphing skill warns Claude against centering a rolling average. Its own helper is trailing instead, and at the start of the series each point is the average of the values available up to then. That helper lives in chartkit, the set of charting primitives that ships with the skill, and has this signature:

```python
rolling_mean(values, w)
```